Amara, an executive assistant at a university, digs through old threads and compares calendars by hand whenever her dean needs a committee meeting. She would like Claude to find the background, pick a time, and send the invite.

With her work or school account, the Microsoft 365 connector handles the first two parts through Outlook: Claude can search email threads and email in her Archive folder, and find meeting times. The invite is a change, so it needs write actions, which administrators turn on for the organization. When they are on, Claude can send mail, move messages to Deleted Items, and manage drafts, categories, mail filters, and automatic replies. It can also create, update, and delete calendar events and send invitations to attendees. With write actions off, Amara gets the search results and meeting times and sends the invitation herself.